**"Here's my agent" and an empty screen**

At a catering-logistics company, Wen tells a teammate to look at the menu-costing agent she built in the browser. The teammate, who has the `user` role, can't find it. Neither of them can find the sessions that the backend starts with the server API key.

The console of a self-hosted Claude Managed Agents server applies the same roles as the API. Administrators see everything on the server. People with the `developer` or `user` role see every environment, but only the agents, sessions, vaults, memory stores, and skills created under their own sign-in.

An agent or session created with the server API key, such as the quickstart's, appears only to administrators. To inspect the backend's runs, an administrator selects **Sessions** in the sidebar and then selects the session.